A progress update in the Claude API is a brief note from Claude that appears between one tool call and the next. It says what Claude has found and what comes next. An app can put these notes in a status line during tool use, so users can follow the work while Claude's thinking, its reasoning before an answer, remains hidden from them.